When a request for a remote session's transcript comes back with 403 Forbidden, check which key was sent. Admin API keys (`sk-ant-admin01-...`) are refused by the Compliance API's session endpoints, which are limited to Claude Enterprise organizations. This cURL request shows the working form for session `cse_01WpQrStUvXyZaBcDeFgHjK6`:

```bash
curl --fail-with-body -sS \
  "https://api.anthropic.com/v1/compliance/apps/sessions/remote/cse_01WpQrStUvXyZaBcDeFgHjK6/messages" \
  -H "x-api-key: $ANTHROPIC_COMPLIANCE_ACCESS_KEY" \
  -H "anthropic-version: 2026-10-21"
```

The variable in the `x-api-key` header must hold a Compliance Access Key, and that key needs the scope `read:compliance_user_data`.